**Mobbin and Its Connection to Claude**

Mobbin is a platform for finding design references, meaning examples that a designer consults while working out a design. Its references concern UI (user interface) and UX (user experience) design, and they cover three kinds of digital product: mobile apps, web apps and websites.

Mobbin has a listing in the Claude marketplace on claude.com, under the short tagline "Find UI & UX design references." That listing makes two claims about the platform's standing. First, it calls Mobbin "the industry standard in UI & UX design references for mobile apps, web apps, and websites." Second, it says that the platform "serves millions of product builders and designers across the world to help them design better digital experiences." Both statements are the listing's own description of Mobbin and should be attributed to it when repeated.

The item on offer in the listing is the Mobbin connector, which links Mobbin with Claude. Its stated purpose is research and exploration: the listing invites users to "Connect Mobbin with Claude to better research and explore UI & UX design ideas." The connector therefore brings a platform of design references together with Claude for people who are investigating interface and experience ideas.